**Resume Generator demo finished, but where is my file?**

*Ran `npm start` with a name on the Claude Agent SDK resume demo. Where's the result?*

Check this path:

```
agent/custom_scripts/resume.docx
```

The Resume Generator demo in the anthropics/claude-agent-sdk-demos repository saves its generated resume there. The file is called `resume.docx`, and it sits in the `custom_scripts` folder inside `agent`. It is a professional one-page Word document about the person whose name you passed to `npm start`. The demo creates it in its final step, when it executes the JavaScript file that it generated to build the resume with the `docx` library.